**Q: Our MES export sat unchanged for weeks once and nobody caught it. Would the data-consolidate skill in Claude for Manufacturing just join it quietly? And does it read the whole folder every time?**

No on both counts. data-consolidate is the skill in Anthropic's Claude for Manufacturing plugin that joins a plant's scheduled exports and connector data into one dataset. When an export is stale by weeks, the skill tells Claude to make the freshness check "loud, at the top, never a footnote."

Folder size is handled separately. If the export folder holds something like three months of daily files, the skill tells Claude to offer a choice between the latest file and a date range. Reading everything is never the default.